**Q: I'm adding checks to my first Claude Code slash commands. Are there general rules for doing validation well?**

The command-development skill of the plugin-dev plugin (anthropics/claude-plugins-official) gives four best practices for validation: validate early in the command, provide helpful error messages, suggest corrective actions, and handle edge cases gracefully. Its example commands put these to use. The deploy example checks the environment argument on its first line, and for an invalid value it explains that `dev`, `staging` and `prod` are valid and shows the usage `/deploy [environment]`. The configuration example, on finding a file missing, explains where to place it, shows the expected format and provides an example configuration.